**Q: I believe the Claude Cookbooks `model-check` command looks out for model names that aren't public, and not just old ones. Have I got that right?**

Yes. The third check in the `model-check` command, defined in `.claude/commands/model-check.md` in anthropics/claude-cookbooks, reads: "Flag any internal/non-public model names". If one of the changed files under review contains such a name, Claude is told to flag it.

This check stands apart from the one for older models, which sorts them into superseded and retired or deprecated. It sits alongside the first check, which asks whether all model references come from the current public models list that Claude fetches from https://platform.claude.com/docs/en/about-claude/models/overview.md.